**Where a fork's instruction belongs**

A fork branches off an existing Claude API conversation and continues it another way. On models with preserved thinking, such as Claude Opus 5.6, the branch's instruction goes in its first new user message, or in a `role: "system"` message placed after that user message on a model that accepts system messages. The shared history before it stays as it was. Thinking can't be carried into a conversation whose history differs, so a conversation like that begins from a summary.